**Q: I've set up a few integrations before, and I assume the Zoho WorkDrive connector in the Claude marketplace can only change or share things if it has been granted permission. Is that correct?**

That's correct. The marketplace listing for the Zoho WorkDrive MCP connector says: "With the required permissions, it can create, update, move, and share files and folders." Four actions fall under that condition. Creating a folder, updating a file, moving an item to another location, and sharing a file or folder all depend on the connector having the permissions that are required. Once those are in place, an AI assistant can carry out these four operations in Zoho WorkDrive from natural-language requests.